**In my Zoom Video SDK app I can see my own camera but nobody else's. A colleague gets no stream at all, and another gets auth errors on join. Same bug?**

Probably three separate ones. The fast decision tree in the Zoom plugin's Video SDK runbook, in Anthropic's `knowledge-work-plugins` repository, maps each symptom to its own cause. When only local video works, as in your case, the event-driven remote attach flow is missing. When there is no media stream, check the lifecycle order, because `getMediaStream` must come after `join`. Join auth errors point to the token: either the JWT claims don't match or the token has expired.